**I already include `change.patch` with each variant of my `/claude-api build-eval` eval, so surely copies of the edited files aren't needed too?**

They are needed, because they feed a different view. `change.patch`, the unified diff of edited harness files, supplies the diff view in the report's Harness Changes panel. The cumulative diff versus baseline comes from before/after snapshot pairs.

For each file you edited, drop two copies in the non-baseline variant's directory (`v1/`, `v2/` and so on), named `<name>.before.<ext>` and `<name>.<ext>`. If you edited `prompt.txt`, the pair is `prompt.before.txt` and `prompt.txt`. Leave the pairs out and the eval report has no cumulative vs-baseline diff. Nothing errors when they are missing.